**Q: My Account Intelligence Agent from the agent-sdk-workshop told me A-2201 is an easy renewal. I heard it's supposed to find a problem. What did I do wrong?**

Look at your prompt, because in this breakout the prompt determines how deeply the agent digs. "Summarize the account" gets the surface result: the agent reads the happy numbers for A-2201 (Pelledryn Data Sciences), such as usage up 40% quarter over quarter and zero support tickets, and calls it an easy renewal. Use this instruction instead:

```
Check every interaction against the risk playbook before assessing health
```

That wording leads the agent to find the note in the interaction history that the executive sponsor is leaving, cross-reference the `kb-churn-signals` playbook, which ranks sponsor departure as the #1 leading indicator of churn, and flag the risk.